The lowest starting price among the current Claude Fable 5.2, Opus 5.6, Sonnet 5.6, and Haiku 5.5 models is $0.10 for input and $0.50 for output per million tokens, quoted as a "from" price. It belongs to Claude Haiku 5.5, which matches the other three on context (1M tokens) and synchronous output (128K tokens). Haiku 5.5 knows most reliably about the period through June 2026, defaults to `medium` effort on the Claude API, and lists adaptive thinking without the "always on" label that the others carry.